**`headersHelper` for plugin downloads**

`headersHelper` names a command that Claude Code runs to produce HTTP headers for authenticating a plugin `archive` download. Claude Code sends the JSON object that the command prints as the headers for the place where the command is set, either a marketplace's `url` source or a plugin's `marketplace.json` entry. Use it instead of `headers` when the value is short-lived, such as a token your registry generates on request. It requires Claude Code v2.1.238 or later. A command that mints a bearer token prints output like this:

```json
{"Authorization": "Bearer eyJhbGciOiJSUzI1NiJ9"}
```